Mateo's build-monitoring panel sometimes loses its connection and reconnects to an agent process that never stopped. After reconnecting, the panel showed an empty task list even though jobs were still going, so he cached the old list and hoped it was current. The panel is a host for the Claude Agent SDK for TypeScript and sends `initialize` again when it reconnects. Version 0.3.239 made a repeated `initialize` on a running process be followed by a `background_tasks_changed` snapshot of the live background tasks, so reconnecting hosts see work that is still running. On 0.3.239 or later, Mateo drops the cache. After the repeated `initialize` he waits for the `background_tasks_changed` message and rebuilds the task list from that snapshot.